When an account's role falls short of what a webhook management call needs, the call is denied and the missing permission is named in the error. Consider a personal key whose account has the `developer` organization role: it can list endpoints, but deleting one is reserved for `admin`. In organization webhooks, a beta feature of the Claude API, the status code for a role without the needed permission is `403`.